If the result of a stopped Claude Security scan has already arrived, Claude does not relaunch it; it picks up at the `save_result.py` step of the scan's own recipe. Which recipe that is depends on the `mode` of the scan's `Workflow` call: `scan` points to `scan-codebase.md`, anything else to `scan-changes.md`. Claude rereads that file and follows its wait, its `save_result.py` step, its Delivery and its delivery message. The instruction comes from `continue-scan.md` in the Claude Security plugin for Claude Code.